**Why an existing Claude subscriber may pay in a different currency than a new one**

Two people in the same region can hold web-purchased Claude Pro, Max, or Ultra plans and still pay in different currencies. A newcomer is offered the currency, or choice of currencies, available to new subscribers in that region, while some current subscribers pay in another one. The thing that differs between them is the subscription currency. Moving to the new-subscriber option requires letting the current plan end through cancellation and then buying a plan again.